**Adaptive thinking's two data-handling statuses**

Adaptive thinking has two data-handling statuses on Claude Platform, and both read "Eligible" for the `/v1/messages` endpoint. The first is HIPAA, which carries no stated qualifier. The second is zero data retention (ZDR), whose eligibility has a condition: restrictions apply to the models that Anthropic classes as Covered Models. The feature itself is the one where Claude determines, request by request and with no token budget, whether to think and how much.